**A three-step path for learning to build agents in Python**

Someone learning `claude_agent_sdk` can progress from one simple agent, to several coordinated agents, to an agent that works with outside systems over the Model Context Protocol (MCP). Each stage has its own notebook: simple research in 00 (Research Agent), orchestration of multiple agents in 01 (Chief of Staff), and external integration in 02 (Observability Agent). As of September 12, 2025, those three notebooks made up the whole of the Claude Cookbook's agent SDK tutorial series.